A `503` response from the Set RBAC Group Claude Code Managed Settings endpoint, `POST /v1/organizations/claude_code/managed_settings/rbac_groups/{rbac_group_id}`, does not prove that the write failed. The RBAC Group's Claude Code managed settings may have been applied anyway. Retrying the same write is safe. The endpoint is part of the Claude Code Managed Settings API, which is in beta and offered to Claude Enterprise organizations only.